A long turn from Claude Opus 5.6 that stops early may have hit a token limit set too low, since thinking uses up the same allowance. For agentic coding, begin with 128,000. For other work running at `xhigh` or `max` effort, begin with 64,000, and use streaming at either size. The Messages API parameter to revisit is `max_tokens`, written `MaxTokens` in C# and Go and `maxTokens` in Java and PHP.